**Claude Tag's searches aren't controlled from the claude.ai chat setting**

An admin who wants to change how Claude Tag searches the web in Slack might look in the organization's claude.ai admin settings and find a control that seems to match. It won't affect Claude Tag, neither in a channel nor in a direct message with `@Claude`. That control applies to claude.ai chat only, and it is the web search capability setting.